**`RBACGroups.Members.List` and `Members.Add` (Anthropic Go SDK, beta)**

`client.Beta.Organization.RBACGroups.Members.List` lists the members of an RBAC (role-based access control) group. It takes the `rbacGroupID` string and an `anthropic.BetaOrganizationRBACGroupMemberListParams` query, calls GET /v1/organizations/rbac_groups/{rbac_group_id}/members, and returns `*pagination.PageCursor[anthropic.BetaRBACGroupMember]`. `client.Beta.Organization.RBACGroups.Members.Add` adds a member by sending POST to that same path with an `anthropic.BetaOrganizationRBACGroupMemberAddParams` body, and it returns `*anthropic.BetaRBACGroupMember`. Both methods are beta in the Anthropic Go SDK.

```go
page, err := client.Beta.Organization.RBACGroups.Members.List(ctx, rbacGroupID,
	anthropic.BetaOrganizationRBACGroupMemberListParams{})

var body anthropic.BetaOrganizationRBACGroupMemberAddParams
member, err := client.Beta.Organization.RBACGroups.Members.Add(ctx, rbacGroupID, body)
```